Fatima writes developer documentation. She has updated a README and a notebook for Anthropic's Claude examples, and she worries about three things: broken URLs, outdated model names and the notebook's overall quality.

The Claude Cookbooks repository (anthropics/claude-cookbooks) includes a slash command for each worry. A slash command is an instruction that begins with `/`, and these three work in both Claude Code, for local development, and GitHub Actions CI, the repository's automated pipeline.

- `/link-review` validates links in markdown and notebooks.
- `/model-check` verifies that Claude model usage is current.
- `/notebook-review` runs a comprehensive notebook quality check.

In Claude Code, Fatima types them as the CONTRIBUTING.md shows:

```bash
/notebook-review skills/my-notebook.ipynb
/model-check
/link-review README.md
```

In these examples the notebook and link commands are followed by a file path, while `/model-check` is run alone.